**Decision guide: is the webinar "Claude Cowork in an Hour: Where do I start?" the right session for you?**

*Do you have access to Claude Cowork?* Anthropic aims this webinar at anyone who has access and isn't yet sure what to do with it.

*Which question are you stuck on?* The intended viewer is past "what is this" and stuck on "what now." If that describes you, Anthropic's description says the hour is meant for you.

*Does your role matter?* Anthropic names three groups: individual contributors, team leads, and people rolling Claude Cowork out to their department.

*How much preparation can you spare?* None is required. There are no prerequisites and nothing to set up. The webinar is offered on demand and takes an hour, during which a few Claude Cowork tasks are carried through from beginning to end. The featured speakers are Matt Piccolella (Product at Anthropic) and Amelia Pedone (Customer Success at Anthropic).

*Do you struggle to choose which work to delegate?* The session includes a quick framework for picking the next task. It separates work worth handing off to Claude Cowork from work that is faster to do yourself, and it shows how to tell the two apart before you start.

*Does Claude Cowork occur to you only after you have begun the work?* The webinar also teaches one question to ask yourself before starting any task. Its stated purpose is to make Claude Cowork the default instead of the afterthought.